`CallToolResult` is the result type that a tool produces in `rmcp`, the Rust SDK for the Model Context Protocol (MCP). It can carry two channels at once. Its `content` holds the human-readable text, and its `structured_content` holds JSON that matches the tool's output schema, the JSON Schema that the tool advertises for its results. Given a `String` named `text` and a serialized JSON `value`, both channels are filled like this:

```rust
let mut result = CallToolResult::success(vec![ContentBlock::text(text)]);
result.structured_content = Some(value);
```